Four things can replace the account-type model that Claude Code would otherwise pick. An admin may have set an organization default model, which Claude Code v2.1.196 and later adopts after it passes restriction checks. You may have set `ANTHROPIC_DEFAULT_MODEL`, which applies only under certain conditions. A model may be recorded on your account. Managed settings may enforce the `availableModels` allowlist, leading to a different model from that list. Any of these can change what the `default` alias points to.